"Why does storing the rulebook for reuse cost more than just sending it?" asks the developer of a board-game rules referee built on the Claude API. She had priced the tokens that get saved for later calls at the ordinary input rate, and her forecast came in low.

Those tokens are prompt cache writes, and they carry a premium over regular input that depends on the cache duration:

- 5-minute duration: 1.25x the input rate
- 1-hour duration: 2x the input rate

Her forecast therefore needs cache writes as a separate line, priced by the duration that the requests use, next to regular input, cache reads and output. The multiplier structure is published on the pricing page. She should take the values from that page when she fetches the per-model rates, because remembered figures are not a sound basis for a cost baseline.